**Looking into how a subagent reached its result**

A subagent returns a surprising report in a Claude Managed Agents (beta) session, and the developer wants to see the reasoning and tool calls behind it. The primary thread gets critical events proxied to it, but that condensed view is not where this detail is examined. The place to look is the agent's own session thread. Listing that thread's events gives what already happened, and live events are served at `/v1/sessions/{session_id}/threads/{thread_id}/stream`.